**Comparing five open tabs without copying text**

A graduate student has five summer course pages open in Chrome. She has been pasting chunks of each into a separate chat window to ask how they differ.

The side panel of Claude in Chrome, a browser extension for paid Claude plans, puts Claude right next to the page. She clicks the Claude icon in the Chrome toolbar, and the panel opens and stays visible while she browses. Claude sees what is on the page and can act on it by reading, clicking, typing, navigating, and filling forms.

The panel suits in-the-moment browsing tasks:

- Summarizing or comparing what is open across tabs
- Pulling details off a page into a note, doc, or form
- Walking through a task on a site step by step while she watches

Because Claude acts on websites directly, which is still risky, she should review "Use Claude in Chrome safely" beforehand.